**`/telegram:configure <token>`**

`/telegram:configure <token>` saves a bot token for the Telegram plugin in Anthropic's claude-plugins-official repository. The skill gives Claude five steps:

1. Treat the argument as the token and trim whitespace.
2. Run `mkdir -p` on the resolved state directory.
3. Add or update the `TELEGRAM_BOT_TOKEN=` line in `.env`, with no quotes around the value, preserving other keys.
4. Run `chmod 600` on `.env`, because the token is a credential.
5. Confirm, then show the no-argument status so the user sees where they stand.